Tracking and optimizing resource allocation becomes easier, Anthropic says, when API usage and costs are visible for each environment separately. Developers managing multiple Claude deployments can get such a breakdown in the Anthropic API Console. Anthropic listed it as "Monitor usage efficiently" among the capabilities of a feature launched on September 10, 2024, and the unit of the breakdown is that feature, the Workspace.